**Health-check sidecar on the same machine as the worker: any risk?**

*It would be convenient to poll queue stats from the host that runs our self-hosted Claude Managed Agents worker, with `ANTHROPIC_API_KEY` in that host's environment.*

There is a real risk. With `ANTHROPIC_API_KEY` set on the worker host, the agent's tool calls are exposed to a credential scoped to your whole organization. Keep that variable off the machine.

The queue statistics endpoint and the stop endpoint, both in beta, accept either the environment key or the organization API key. The right arrangement is to call them from monitoring or operations tooling located outside the worker host, using the organization API key. Move the health check to another machine.